# Fast mode in Claude Code: what it is and when to use it

Fast mode is a high-speed configuration in Claude Code for supported Opus and Fable models. A supported model runs up to 2.5x faster with it on, and each token costs more. Interactive work, such as rapid iteration or live debugging, benefits from that trade. When cost matters more than latency, fast mode should be off.

## Supported models and billing

On the Anthropic API, three models support fast mode:

| Model | Fast mode status |
|---|---|
| Claude Fable 5.2 | Available |
| Claude Opus 5.5 | Available |
| Claude Opus 5 | Research preview |

Opus 5.6 does not have fast mode generally available on the Anthropic API. For people on subscription plans, fast mode bills to usage credits only.

## Turning it on

The `/fast` command opens the toggle: press Space to switch it on or off, then Enter to confirm. The VS Code extension offers the same control through its **Toggle fast mode** command. Google Cloud is an exception. On Agent Platform and on Claude Models on Google Cloud (Anthropic managed), `/fast` and the `fastMode` setting work differently, and each of those platforms has its own instructions.

After `/fast` enables it, Claude Code prints "Fast mode ON" and displays a small `↯` icon beside the prompt for as long as fast mode is active. On the Anthropic API, the model may change too, because Claude Code moves a session from most models without fast mode to Opus 5.5 by default.

Timing affects the bill. Enabling fast mode at the start of a session is more cost-efficient than switching it on partway through a conversation.